**Q: I manage a team using Claude Code. Can I look at numbers for each developer, or only totals?**

You can look at individual developers. Claude Code's built-in productivity metrics tracking, called Activity Metrics, has an insight named team insights. It shows individual developer metrics, including average daily spend and lines per day. Anthropic's guide "Scaling agentic coding across your organization" lists team insights alongside four other Activity Metrics insights: lines of code accepted, suggestion accept rate, activity trends and spend tracking. When reading the lines-per-day figure, keep in mind that the same guide calls lines of code a notoriously spotty metric for judging agentic coding's impact.